Two architectures were compared in Anthropic's internal defect-search benchmark, both processing a corpus larger than one context window on Claude Managed Agents. In the solo design, one model ran a session per part and each session received the findings so far. In the delegated design, an orchestrator (the lead model) at `high` effort used multiagent orchestration of type `multiagent_20261001` to call one predefined subagent once per part, up to 25 at a time, with inline agents and dynamic workflows turned off. Either way, one extra session without subagents assembled the findings at the end.